# Worked example: finding a memory store's ID on Amazon Bedrock

A developer wants to attach a memory store named "User Preferences" to a session but knows only its name. Attaching takes the store's unique `id`, so she looks it up with the Claude API's beta List Memory Stores (Amazon Bedrock) endpoint.

With her AWS region and credentials in environment variables, she runs:

```bash
curl https://bedrock.$AWS_REGION.amazonaws.com/anthropic/v1/memory_stores \
    -H 'anthropic-version: 2026-10-21' \
    -H 'anthropic-beta: managed-agents-2026-04-01' \
    --aws-sigv4 "aws:amz:$AWS_REGION:bedrock" \
    --user "$AWS_ACCESS_KEY_ID:$AWS_SECRET_ACCESS_KEY" \
    -H "x-amz-security-token: $AWS_SESSION_TOKEN"
```

One item in the `data` array matches:

```json
{
  "id": "memstore_01Wf3kQ8tZxB2mVr7HcJ4aNd",
  "archived_at": null,
  "created_at": "2026-03-15T10:00:00Z",
  "created_by_me": true,
  "name": "User Preferences",
  "resource_arn": null,
  "type": "memory_store",
  "updated_at": "2026-03-15T10:00:00Z"
}
```

All eight fields of a list item are visible. The `type` is the constant `"memory_store"`, and `name` is the human-readable label she searched for. The three timestamps are `created_at`, `updated_at` and `archived_at`, and the null in the last one shows that the store hasn't been archived. `created_by_me` is true, so she created it. `resource_arn` is null, which is what a store created without an ARN returns.

The value she needs is `memstore_01Wf3kQ8tZxB2mVr7HcJ4aNd`. Before saving it to her configuration she validates it against the ID pattern, `^memstore_(local_)?[0-9A-Za-z]{24}$`. A stricter check such as `^memstore_[0-9A-Za-z]{24}$` would wrongly reject IDs that include the optional `local_` segment after `memstore_`.